Partway through a turn in the Claude Code terminal, with Claude still at work, a user may decide that what is left of the turn should run at xhigh effort. On supported models, that is possible without waiting for the turn to finish: entering the keyword `ultrathink` mid-turn raises effort for everything that remains in it.